**Q: Do we have to sign up for EFS to get the data retention exemption on our vendor traffic? They sound bundled.**

They share an application, but the exemption doesn't depend on the terms for Enterprise Frontier Safeguards (EFS, in beta). The exemption lets Covered Models, the Claude models that require data retention, run under your vendor's Legacy zero data retention (Legacy ZDR), and you accept no terms for it. Even a company whose Verification Portal page shows **You're approved** with **Set up organizations**, meaning the EFS terms aren't open to it, can get the exemption where Legacy ZDR applies.

The vendor must have Legacy ZDR and must have completed its own steps with Anthropic. Cyber Verification Program requests aren't covered.